The person who runs the servers for an art gallery's virtual tours is asked whether anything on her side can help the browser video perform well and look sharp.

The Zoom plugin's video-sdk/web skill, in Anthropic's knowledge-work-plugins repository, addresses this under SharedArrayBuffer for HD video. For optimal performance and HD video with the Zoom Video SDK for Web, it says to configure two headers on the server:

```
Cross-Origin-Opener-Policy: same-origin
Cross-Origin-Embedder-Policy: require-corp
```

The first header takes the value `same-origin` and the second takes `require-corp`. The skill adds a note on necessity: as of v1.11.2, SharedArrayBuffer is elective, not strictly required. She can therefore treat the headers as a step for performance and HD quality rather than a strict requirement.